**Briefing: Certificates of Confidentiality in the FDA Protocol Template**

*Context.* FDA-Clinical-Protocol-Template.md, an asset of the clinical-trial-protocol skill in Anthropic's anthropics/healthcare repository, covers Certificates of Confidentiality in Section 10.1.3, Confidentiality and Privacy.

*What it is.* According to the template, a Certificate of Confidentiality (CoC) protects researchers and research institutions from being forced to provide identifying information on study participants to any federal, state or local authority. The template says a CoC may be necessary for some studies, and it marks the related example text "if applicable."

*Where the authority comes from.* Authorization comes from the National Institutes of Health (NIH) through section 301(d) of the Public Health Service Act (42 U.S.C. 241(d)). That provision gives the Secretary of Health and Human Services the authority to protect the privacy of study participants. For more details, the template points authors to the NIH Certificate of Confidentiality Kiosk.

*What the example wording says.* In the sample paragraph, NIH issues the certificate, which protects identifiable research information from forced disclosure. The investigator and others with access to research records may refuse to disclose identifying information on research participation in any civil, criminal, administrative, legislative or other proceeding, whether federal, state or local. The paragraph adds that such certificates help achieve the research objectives and promote participation in studies by helping assure participants of confidentiality and privacy.

*Where it fits among other topics.* A certificate is the template's example of an additional feature that protects confidentiality. It appears in a list of suggested discussion points that also covers the circumstances in which data or samples will be shared with other researchers, situations in which personally identifiable information will be released to third parties, and plans to publish participants' family pedigrees, with measures to minimize the chance of identifying specific families.